APIs organized around helpers, together with a set of constants that identify events, make up the interface a Flutter developer works with when using the Zoom Video SDK's Flutter wrapper. That characterization comes from the partner-built Zoom plugin for Claude, which is kept in Anthropic's knowledge-work-plugins repository on GitHub. The plugin's video-sdk skill states it on a page titled SDK Architecture Pattern.